A maintainer on the Model Context Protocol (MCP) project spends part of every week on the same chores: adding people to teams, adjusting permissions and chasing someone who can change a setting. She wonders whether anyone in the project is responsible for making these errands unnecessary.

The group she is looking for is the MCP Infrastructure Working Group, also called the Infrastructure WG. It is an MCP Working Group whose mission is to build and maintain MCP's shared infrastructure and automation. Its stated aim is to make routine administration self-service for maintainers and contributors, so her repeated chores are the kind of work it exists to automate. The Infrastructure WG tracks tasks in GitHub issues in the relevant repositories, and coordination starts in the Infrastructure Working Group discussion on MCP's Discord, where she can describe what keeps recurring.